Facing a huge AI-assisted change, a staff engineer worries that it will arrive as one pile of code nobody can review. League CEO Dan Galperin described in Anthropic's customer Q&A how the healthcare software company handled this for its system that automatically rewrites the prompts of poorly scoring AI agents. The project began with an exploratory session with Fable running parallel agents to work out what to build, and that session produced the biggest transcript anyone at League has on disk. The implementation was then deliberately broken into eight stacked pull requests, so each layer could be reviewed on its own "instead of landing as one unreviewable blob." According to Galperin, all eight merged, roughly 48,000 lines across 271 files.